Two credentials sit in a contractor's notes, and he cannot remember which belongs to the live chat screen and which to the "call me back later" screen of the Android app he is building. In the Zoom Contact Center SDK for Android, a `ZoomCCItem` defines the channel together with its identifiers, and the Zoom plugin's `contact-center/android` skill states the split as a hard guardrail. Chat, video and ZVA use `entryId`. Scheduled callback and campaign mode use `apiKey`. So the contractor's chat screen needs a `ZoomCCItem` carrying `entryId`, while his callback screen needs one carrying `apiKey`. If he later adds video or ZVA, those take `entryId` as well, and campaign mode would take `apiKey`.